Ingrid, a build engineer, is puzzled. Her Claude Code add-on let a compile command finish and then returned a refusal, and Claude never got the compiler's output.

That is how the mod event `tool.call` behaves: a `deny` returned after `next` resolved withholds the tool's result from Claude. Her hook had this shape:

```javascript
on('tool.call', { tool: 'Bash' }, async ($, e, next) => {
  await next(e)
  return { deny: 'Output held back.' }
})
```

Awaiting `next(e)` lets the tool run, so the late `deny` can't prevent the command; it holds back what came out. To stop a command, Ingrid returns `deny` without calling `next`. To give Claude the output, she returns what `next(e)` resolved to. A `.catch` handler on `tool.call` faces the same choice: testing `next.called` and returning `next(e)` when it's true passes along the existing result.